Before trimming history after a pause, an application should confirm that a summary actually came back. With `pause_after_compaction` enabled on the beta `compact_20260112` edit (automatic summarization at a token threshold in the Claude Messages API, header `compact-2026-01-12`), two situations produce a pause with nothing to continue from: the API writes no summary, or safeguards block it. Either way, the original messages have to be kept for the next request. The field to inspect is `content` on the `compaction` block (`Content` in C# and Go). Go shows `""`, Java `Optional.empty()`, Python `None`, Ruby `nil`, and raw JSON `null`.